**My tools already declare global entry points under `openai/ui`. After migrating from the OpenAI Apps SDK, I can assume they're done for Claude, right?**

Don't assume that. When you move from the OpenAI Apps SDK to the MCP Apps SDK with global entry points declared under the `openai/ui` key, check what else each tool needs in Claude, under "Mark a tool as a global entry point" in the Claude docs. Entry points let people open your MCP App from the **Artifacts** page in Claude without asking Claude for it. They need a connector backed by a remote server. In custom connectors they aren't available in every organization, and a directory connector gets them only under a Verified listing, not a Community one.